**Extra cleanup for installations that used a cloud provider**

If the Claude Code GitHub Action was set up with a cloud provider (Amazon Bedrock, Google Cloud's Agent Platform, or Microsoft Foundry), a full removal has two additional parts. One is the custom GitHub App, which gets uninstalled along with two secrets, `APP_ID` and `APP_PRIVATE_KEY`. The other is the set of provider secrets, which get deleted. Names to look for include `AWS_ROLE_TO_ASSUME` and the secrets matching `GCP_*` or `AZURE_*`.